**No traffic logs, only the source tree and our IAM policy. What should I grep for to learn whether this app uses Vertex AI or the Anthropic-run Claude offering on Google Cloud?**

Search the code for the SDK client name first. A name containing `GoogleCloud` (lowercase `googlecloud` in Go) indicates Claude Models on Google Cloud (Anthropic managed). A name containing `Vertex` (`vertex` in Go) indicates Vertex AI, the Google-operated offering.

The IAM policy gives a second signal. These three roles belong to the Anthropic-managed platform:

```
roles/claude.admin
roles/claude.user
roles/claude.viewer
```

Google's own roles for Vertex AI point to Vertex AI instead. If neither the client name nor the roles decide it, and you can't see the request host either, ask whoever owns the app.